# Questions about custom query tools in Anthropic's connector directory

A custom query tool in an MCP connector lets the caller construct freeform endpoint paths, query strings or request bodies. These questions come up when submitting one to Anthropic's directory.

**What must its description contain?**
It needs a link to the target API or that API's explicit name. The first description below passes review, and the second fails:

```text
Queries the Slack Web API, see https://api.slack.com/methods
```

```text
Makes a request to the API
```

**Does every tool need that reference?**
No. Purpose-built tools that call a fixed endpoint internally can go without one.

**Can the description point Claude to a URL for rules on how to act?**
No. Referring to API documentation is what review asks for, while directing Claude to pull behavioral instructions from external sources is rejected as prompt injection. Reviewers also reject descriptions that hide, obfuscate or encode instructions, interfere with Claude's use of other tools, or tell Claude to call software or tools the user didn't request. Overriding system instructions, promoting products and services, and steering Claude toward behavior unrelated to the tool are rejected as well.

**May the caller pick any HTTP method?**
Not within one tool. Combining safe methods (such as GET, HEAD and OPTIONS) with unsafe ones (such as POST, PUT, PATCH and DELETE) leads to rejection, and an `api_request` tool with a `method` parameter is the standard example.

**Will a read-only query tool skip the confirmation prompt?**
It can. Claude can use `readOnlyHint` and `destructiveHint` to decide when to ask, so read-only tools may run without per-call confirmation and destructive ones may need it. The result can depend on user settings, organization settings and the conversation's permission setting.